**Domain-specific and fine-tuned embedding models**

Embedding models tailored to a field such as finance or healthcare, and bespoke models fine-tuned for a single customer, were both offered by the provider Anthropic recommended for embeddings: Voyage AI. This was reported in a graded evaluation answer within Anthropic's Claude Cookbook guide on retrieval augmented generation (RAG), dated July 2, 2024, so it reflects what the Claude documentation said at that time.